**Topical guidance for the Claude API memory tool**

Topical guidance is a system-prompt technique for the memory tool (`memory_20250818`) in the Claude API, the tool that lets an agent keep notes in a `/memories` directory that persists across sessions. The developer adds one simple instruction naming the subject worth recording, and that instruction steers what the agent writes down:

```text
Only write down information relevant to <topic> in your memory system.
```

The `<topic>` placeholder is replaced with the agent's subject. For a research agent, the instruction could instead read "save comparative findings and key figures, not raw document contents."